Keeping recommendations within the approved budget is the condition attached to one skill in Automations.app's Quora Ads Optimizer, a plugin in the Claude marketplace. An advertiser who needs a diagnosis of Quora Ads bids, targets and pacing, with advice that does not go beyond that budget, would turn to `quora-ads-bidding-pacing`.